**Is the wrong MCP tunnel value on the first host or only on an added one?**

Where the mistake sits determines the work on a Docker Compose Claude Enterprise MCP tunnel whose server certificate setup issues (release 3.0.0 onward for research preview tunnels). An error limited to an added host needs neither removal of the stored domain nor a setup run. In other cases the first host goes first, with setup rerun and the change applied, and all hosts added from it follow. Each added host being corrected gets a fixed `.env`, a connect token if the ID is new, and finally a copy of the first host's certificate, which applies the change.